Scheduled deployments give Claude Managed Agents (beta) cron-style recurring runs. The feature involves two kinds of object, deployments and deployment runs, which the SDK exposes under `client.beta.deployments.*` and `client.beta.deployment_runs.*` with the `managed-agents-2026-04-01` beta header set automatically. Pausing is supported, and so is auto-pause. To cap what the recurring work spends, use deployment budgets, whose amounts are in cents ("500" is $5).